**Working with Claude Code from a mobile or web client**

Someone using Claude Code from mobile or web got file suggestions on April 17, 2026, when those clients were allowed to query `@`-file autocomplete. On the same date the `/extra-usage` command started to work there too. Version 2.1.113 delivered both changes, and the feature that these mobile and web clients belong to is called Remote Control.